**Weird one: in my Claude API eval, the configuration everyone expected to win came in last. Have I discovered something about the model?**

Probably not, so suspect the eval first. In practice the most surprising eval results usually turn out to be bugs in the eval rather than facts about the model. A broken eval still produces confident-looking numbers, and they point in the wrong direction, which is why a comparison of models, prompts or configurations means something only when the eval is sound. Before you share the ranking, audit the cases, the harness, the cost and latency measurement and the grader, and check that there is enough signal for the decision.